When an AI research answer states a deadline, quotes pricing data or describes a regulation, a small business owner should mark that claim and check it against a primary source. Flagging specific claims in this way is part of Discernment, the critical evaluation of AI output. The Claude Academy course AI Fluency for Small Businesses treats Discernment as a required step of researching with AI and says it cannot be skipped as optional.